Another model's thinking blocks, left in the history when a Claude API conversation changes models, belong in the next request. The API sorts them out: any block the current model is unable to read gets dropped, and nothing is charged for it. Removing the blocks in application code has a downside, since doing so also forfeits a fallback credit.